**`tracer_provider` by language**

`tracer_provider` tells the Anthropic SDK which tracer provider, the OpenTelemetry object that creates spans and passes them to an exporter, should get its spans. Left unset, it is the provider that your application registered. TypeScript, Java and PHP call the option `tracerProvider`, Go has `option.WithTracerProvider()`, Rust has `OpenTelemetry::tracer_provider()`, and C# uses `AddSource("com.anthropic.sdk.csharp*")`. In Python it is a key inside `open_telemetry`, and passing that option overrides the `ANTHROPIC_OPEN_TELEMETRY*` environment variables:

```python
from anthropic import Anthropic
from opentelemetry.sdk.trace import TracerProvider

provider = TracerProvider()
client = Anthropic(open_telemetry={"tracer_provider": provider})
```